**Q: I want Claude to create a Zoom Doc and read it back later. I figured the main Zoom MCP connector handles that too. Does it?**

The Zoom plugin routes that work elsewhere. Its `zoom-mcp` skill says to create or fetch a Zoom Doc with the dedicated `zoom-docs-mcp` server rather than the main `zoom-mcp` server. The Docs server is bundled separately in the plugin, is hosted at `mcp.zoom.us`, and is purpose-built for Zoom Docs creation and retrieval.

The skill names two tools as officially documented on the Zoom Docs MCP page: `create_file_with_content` and `get_file_content`. The plugin's README also lists a separate environment variable for a Docs token, `ZOOM_DOCS_MCP_ACCESS_TOKEN`.